**MCP elicitation**

MCP elicitation lets a Model Context Protocol (MCP) server ask the person using Claude for input while a tool call is in progress. The request takes one of two shapes: a form or a link. It is available on MCP specification version 2026-07-28. Elicitation comes with its own limits, and developers should check where Claude shows these requests before relying on them.